**Post-mortem: a Go service that ran tools without checking the stop reason**

Consider a hypothetical service built on the Claude Messages API with the Anthropic Go SDK. Its hand-written loop scanned each response for tool calls, ran whatever it found, and sent the results. A review of that design finds two defects.

*Defect one: no gate before execution.* A response's `StopReason` says why generation ended. Only `tool_use` makes the tool calls safe to run, because any other stop can leave a call cut off. The service could therefore act on an incomplete call. The repair is a check that comes after the `pause_turn` handling and before any tool executes.

*Defect two: no guard on an empty result list.* On rare occasions the stop reason is `tool_use` and yet the response contains no tool call. The service would then build a user message with nothing in it. The repair is to leave the loop when `toolResults` is empty.

```go
messages = append(messages, resp.ToParam())
// ... print text, then continue on anthropic.StopReasonPauseTurn ...

if resp.StopReason != anthropic.StopReasonToolUse {
    break
}

toolResults := []anthropic.ContentBlockParamUnion{}
// ... run each tool call and append its result block ...

if len(toolResults) == 0 {
    break
}
messages = append(messages, anthropic.NewUserMessage(toolResults...))
```

Those two `break` statements are the loop's normal exits. The first fires when the stop reason is neither `anthropic.StopReasonPauseTurn` nor `anthropic.StopReasonToolUse`, and the second covers the rare empty case.

Two more lines in the repaired code deserve a note. The opening line records the assistant reply before its tool calls are handled, with `resp.ToParam()` converting the response `Message` to a `MessageParam` in one call. The closing line returns every result together in a single user turn, which is possible because `anthropic.NewUserMessage` is variadic.